Each test of a bakery production planner changed the prompt, the token limit and Claude's spending setting together, so its developer can't tell what caused the slower replies. An effort sweep fixes that by holding everything constant except effort, the setting for how many tokens Claude spends on a response. With the Anthropic Python SDK, the loop looks like this:

```python
import time
import anthropic

client = anthropic.Anthropic()
prompt = "Plan tomorrow's bake for 120 loaves with two ovens."

for effort in ("low", "medium", "high", "xhigh", "max"):
    started = time.monotonic()
    response = client.messages.create(
        model="claude-opus-5-6",
        max_tokens=16000,
        output_config={"effort": effort},
        messages=[{"role": "user", "content": prompt}],
    )
    seconds = time.monotonic() - started
    details = response.usage.output_tokens_details
    thinking = details.thinking_tokens if details else 0
    output = response.usage.output_tokens
    print(f"{effort}: {output} output, {thinking} thinking, {seconds:.1f}s")
```

The model, `max_tokens` and messages stay fixed, `time.monotonic()` measures elapsed seconds, and each level prints one line with output tokens, thinking tokens and time. On a different model, remove any level that the model lacks.